**Avoiding a filter on top of a filter**

If the model that hunts for bugs prunes its own list and a later step prunes it again, a real bug can be lost before the later step ever sees it. In a Claude Sonnet 5 review harness with its own verification, deduplication or ranking stage, make the division of labor explicit in the prompt. State that during the finding stage the model is responsible for coverage, not filtering, in words such as "Your goal here is coverage."